Emphasis words such as "IMPORTANT" and "YOU MUST" in CLAUDE.md, the guidance file Claude Code loads at launch, rarely rescue a rule that Claude keeps missing. Current models follow a plainly worded line, and piling on emphasis mostly makes Claude over-apply the rule. Two other fixes fit better. A rule that cannot bend should become a hook, which is code that runs before Claude takes an action and can block it. A rule that is getting lost calls for a shorter CLAUDE.md file.